When a seller's Amazon listing isn't buyable, the seller needs the specific reason and the step to take next. Three conditions make a listing buyable, and a complete product and a valid purchasable offer are among them. The Amazon Selling Partner plugin for Claude, currently in beta, has a skill described as checking all three and reporting the reason along with the next step. Its name is `listing-buyability`.